Marisol teaches first-year composition at a community college and has worked through the lessons of Teaching AI Fluency on Claude Academy. Before she opens the last step, she wants to know how long the test is and how many mistakes she can afford.

The last step is the final quiz of Teaching AI Fluency. It has 12 questions, and a score of 80% or higher passes. Marisol can do the arithmetic herself, assuming that each question counts equally: 10 correct answers out of 12 is about 83%, which clears the bar, while 9 out of 12 is 75%, which falls short. On that assumption she can miss two questions at most. Once she reaches the 80% pass mark, Claude Academy adds the completion badge for the course to her account.